**Q: What arguments does the PHP SDK want for editing an existing Claude Managed Agent? I only need to change its instructions.**

Pass three things to `$client->beta->agents->update()`: the agent's ID as the first positional argument, its version as `version:`, and the fields you're changing as named arguments. The instructions are the system prompt, so that field is `system`. Given an `$agent` object from the beta create call:

```php
$updatedAgent = $client->beta->agents->update(
    $agent->id,
    version: $agent->version,
    system: 'You are a helpful coding agent. Keep answers short.',
);
echo "New version: {$updatedAgent->version}\n";
```

Because each version of an agent is immutable, an update that changes the agent produces a new version. You read it from `version` on the returned object, `$updatedAgent->version` here.